`anthropic-storage-<RoleDigest value>` is the only stack name that the Enterprise Frontier Safeguards (EFS) CloudFormation storage template accepts, where `RoleDigest` is the 20-character value in the role names. Any mismatch produces an error about `Fn::Select` and changes nothing, so put the right value in both the name and the parameter. A stack that exists under a different name cannot take the file; leave it alone and contact Anthropic. To fix a wrong digest before "Test setup" has passed, delete the stack and its unused bucket, then deploy again. Later, altering `BucketName`, `OrganizationId` or `UserProfileId` cuts off Anthropic's access to that bucket.